A Claude Tag blocked channel pattern, when the Claude app is installed for an entire Slack Enterprise Grid organization, can be relied on in a channel belonging to one workspace only if the pattern is on the **Slack** page, the Grid is paired with the `enterprise_` code, and no other Claude organization is paired to a workspace in the Grid. If any condition fails or can't be confirmed, also turn off **Enable Claude Tag in this channel** atop the channel page's **General** tab (unavailable if the **Slack** page shows **Respond in channels**) and run `/remove @Claude` there. A member can add Claude back.